A developer upgrading a C# note-taking app to v13 of the Claude API's `Anthropic` package runs a search-and-replace on every `.Type.GetString()` call. The result breaks some lines that were fine and misses code that checks which memory command arrived.

The v13 change applies to union classes, which hold one of several variants, and it covers the property that tells those variants apart. Usually that property is `Type`. A few unions use `Name` or `Command`, as with `BetaMemoryTool20250818Command.Command`. These also move from `JsonElement` to `ApiEnum<string, T>`, where `T` is an enum with one member per variant, so code reading them needs updating too.

Variant classes are left alone. `TextBlock.Type` is still a `JsonElement` in v13, while the union's `ContentBlock.Type` is the enum wrapper. The developer restores the original calls on variant classes and adds `Name` and `Command` properties on unions to the review.